To check whether a Claude plugin can reach its outside services yet, go to claude.ai/customize/plugins/yours, open the plugin and read the status beside each connector. One that's missing from your account or still awaiting a connection reads **Not added** or **Not connected**, and the same page is where you fix that, though Team and Enterprise members may need an Owner to add it first. One that needs no further action reads **Connected**. These labels appear under the **Connectors** heading.